**Q: New to Claude. How do I make a project?**

It takes a few minutes:

1. Hover over the left sidebar in Claude and click "Projects," or go directly to your projects page.
2. Click "+ New Project" in the upper right corner.
3. Enter a descriptive name, such as "Q4 Marketing Campaign."
4. Write a brief description of what you're working on. It helps you and your teammates understand the purpose, though Claude doesn't see it directly.
5. Pick a visibility setting. You can keep the project private or, if you're a Claude for Work user (Team or Enterprise plan), share it with your organization.

After that, add project instructions to guide Claude's behavior and upload documents for Claude to reference.